An invoice-reconciliation tool already has TypeScript helpers that upload and download through `client.files`. Adding an agent to the product, the developer wonders whether all of those helpers must be rewritten because examples use the beta namespace.

They can stay. With Claude Managed Agents (beta), file upload and download also work on `client.files`. The call that needs `client.beta.files` is the session-scoped list, the one filtered by `scope_id`. It goes through the beta namespace only so that it can pass the `managed-agents-2026-04-01` header, which that filter requires:

```ts
for await (const f of client.beta.files.list({
  scope_id: session.id,
  betas: ["managed-agents-2026-04-01"],
})) {
  if (!f.downloadable) continue;
  console.log(f.id, f.filename);
}
```

The tool keeps its upload helper for invoices going in, adds this list call to discover what the agent produced, and passes each `f.id` to its existing download helper.